**Ask the platform engineer: "We cached the prompt, so why is it too long?"**

*Our tutoring app on the Claude API sends a long course outline at the start of every request, followed by the student's chat history. We turned on prompt caching for the outline. Students in long sessions still trigger a 400 error that says "prompt is too long". Shouldn't the cached part be out of the way?*

Caching addresses a different problem from the one you have. It alters the price of the cached prefix, while the tokens in that prefix continue to count toward the context window, the working memory that holds your input and Claude's reply. Your outline takes up as much room cached as it did uncached.

The error tells you precisely what went wrong. A 400 `invalid_request_error` reading "prompt is too long" comes back when the input on its own exceeds the model's context window, before any output is considered. Every Claude model responds this way, so it is not a quirk of one version. In your app, each student message and each answer accumulates on top of the outline until the total no longer fits.

Because your sessions approach the limit regularly, use server-side compaction. The server summarizes the earlier parts of the conversation automatically, and the session can then carry on beyond the point where the window would have ended it.

Check your model first. Compaction is a beta feature, available for Claude 4.6 and later models and for Claude Mythos Preview. Caching can stay on for the outline for cost reasons, as long as you count those tokens when you plan space.